**An old test run blocks a manual compaction**

An agent ran its tests in the background an hour ago, received the outcome and moved on. Asking for a compaction now still produces a 400 error, because the running result (`status: "running"`) and the late result that followed it remain in `messages`. On the Claude Messages API, one such async tool result is enough for this error, and finishing the work doesn't lift it. Compact at a token threshold with the `compact_20260112` edit. The parameter to leave unset is `compaction`, which requests compaction on demand.